**`expires_in: 600` came back from Claude's PAR endpoint. Seconds? Milliseconds? And what exactly expires?**

The unit is seconds, and the thing that expires is the `request_uri`. When a Sign in with Claude pushed authorization request (PAR) to `https://auth.claude.com/v1/oauth/par` succeeds, the status is HTTP 201 and the JSON has two fields:

```json
{
  "request_uri": "urn:ietf:params:oauth:request_uri:EXAMPLE",
  "expires_in": 600
}
```

The `request_uri` is a URN that stands in for the values you pushed, and it is valid for 600 seconds, or ten minutes. Redirect the browser to `https://auth.claude.com/oauth/authorize` with it and your `client_id`. Signing in with Claude is in beta, so the endpoint's behavior can change.